**Briefing: How Far Invoices & Payments for GoHighLevel Reaches**

**Subject.** Invoices & Payments for GoHighLevel is a MakeBox plugin for Claude. This briefing covers what it reports about incoming money, what it does beyond billing, and what a plan includes, as stated in its marketplace listing.

**Payment reporting.** Among the plugin's skills, which are named tasks, review-payments is the one for questions such as how much was collected. For a given period it shows the money received through GoHighLevel, along with refunds, failed payments and the biggest customers. The state of subscriptions is part of the same view.

**Work outside billing.** The listing states that users get all MakeBox tools for GoHighLevel, "not only invoices and payments." It puts the figure at more than 700 actions. The areas it names are contacts, conversations, calendars, deals, workflows, emails, social posts and AI agents, and it adds that there are more.

**The fallback skill.** Requests about parts of GoHighLevel other than invoices and payments go to more-gohighlevel-tools, which can both read and change those parts. It can also show everything MakeBox is able to do in GoHighLevel. Its description calls for it when none of the other installed skills fits the request.

**Plan coverage.** In the listing's words, "One MakeBox plan covers all the tools and all MakeBox plugins for GoHighLevel."